Parents in a youth soccer league received every rainout text twice. The league's client started the texting tool when the call appeared on the stream, then started it again when the session reported that it was waiting on that call.

The session uses async tools in Claude Managed Agents (beta, header `managed-agents-2026-04-01`), where the agent can keep working while tool calls run. In such a session, a `session.status_idle` event can list a call that the client already started:

```text
agent.custom_tool_use      E1, send_rainout_text
session.status_idle        requires_action, event_ids: [E1]
```

`E1` is the ID of the call's event. The session goes idle with `requires_action` because nothing else runs while the tool works. Since the client already started `E1`, it can ignore this idle event. The client must run each call only once, so it tracks the IDs that it has started and skips repeats.